**Q: Before we ship on Claude Managed Agents, ops is asking what visibility we get in production. What can I tell them?**

There are two features to mention. Observability in Claude Managed Agents exposes logging, tracing and usage telemetry. Separately, the platform offers webhooks, which deliver events to an endpoint of yours. Using them involves registering that endpoint, verifying the HMAC signature on deliveries, and working within the set of supported event types. Have ops compare the events that they want to alert on against that supported set, and include signature verification in the receiver from the start.